**`allowed_domains` and `blocked_domains` in Claude Managed Agents**

`allowed_domains` and `blocked_domains` restrict which sites a Claude Managed Agents agent's `web_search` and `web_fetch` tools can reach. Set one of them on the tool's entry in the `configs` array of `agent_toolset_20260401`. Two further options are specific to one tool each: `web_fetch` accepts `max_content_tokens`, and `web_search` accepts `user_location`. A `configs` array with both tools restricted:

```json
[
  {"name": "web_search", "allowed_domains": ["example.com"]},
  {"name": "web_fetch", "blocked_domains": ["example.org"]}
]
```